`BetaClaudeTagDefaultSettingSource`, written in responses as `{"type": "default"}`, is a setting source in the beta Claude Tag API. It appears in the `sources` object of a Slack channel and says that no settings level sets a value, so the built-in default applies. A settings level is a place a value can come from, such as the channel or its workspace. The similar-looking `slack_default` type has another meaning: there, the organization's own Slack defaults provide the value.